The `repositories` field of a Claude Tag Bundle is its write access list: the GitHub repositories that Claude may write to, which includes reading them. Its companion, `read_only_repositories`, is the read-only list. The two lists can't overlap. Both fields appear in the Claude Tag API, a beta for Claude Enterprise organizations only. In this response, Claude can write to `acme/api` and only read `acme/docs` through the Bundle:

```json
{
  "type": "bundle_repositories",
  "bundle_id": "capp_011CZkZjLP1cWxj5EtMmdgbq",
  "repositories": ["acme-labs/*", "acme/api"],
  "read_only_repositories": ["acme/docs"]
}
```